Marcus works at a company that resells Claude-powered assistants to other businesses. His script submits conclusions on messages that Anthropic flagged, and it usually succeeds. For one case it returns a 403, even though the same credentials worked a minute earlier. His first guess was a broken key.

Before replacing anything, he should read `error.details.error_code`. The script calls Respond to Review Case, the beta Claude API endpoint `POST /v1/compliance/review/cases/{case_id}/respond`, which closes a compliance review case with the caller's conclusion. If the caller's end customer reviews that case instead of the caller, the endpoint returns a 403 with `case_reviewed_by_end_customer` in that field.

When Marcus sees this code, the cause is who reviews the case: it is his customer. His script can detect `case_reviewed_by_end_customer` and treat it separately from the 400 with `case_closed`, which concerns cases that are already closed.